**Q: How do I see what Claude Tag is hooked up to in a Slack channel?**

Ask it directly in that channel:

```text
@Claude what can you access from this channel?
```

The reply lets you check the channel's connections, which are its links to outside tools such as Google Drive, Notion or Confluence. It is worth running before you ask Claude to search your docs, because searching those sources requires the connection. If the channel lacks one you need, an admin can add it. Questions answered purely from the channel's own history work without any connection.